A 400 error greets Tomás each time he tries to create his market research agent. He wants it to look things up online and open web pages, so he listed those two built-in abilities in its tool settings.

Tomás is using Claude Managed Agents on Amazon Bedrock (beta), where the `web_fetch` and `web_search` tools are not supported. In a Create Agent request (`POST /anthropic/v1/agents`), the `tools` array carries tool configurations, and a `configs` entry holds the settings for one tool. If any `configs` entry names `web_fetch` or `web_search`, the request fails with a 400 error.

To get the agent created, Tomás removes every `configs` entry that names either tool and sends the request again. The `tools` array on Amazon Bedrock still accepts custom tools, which his own API client runs, and toolsets from MCP servers defined in `mcp_servers`.